**The standard error shape in the project tags beta**

The standard error shape is what the Claude Admin API uses for project tags failures: a top-level `type` of `error`, an `error` object holding `type` and `message`, and a `request_id`. Many `400` and `403` errors add `error.details.error_code`, which says what went wrong:

```json
{
  "type": "error",
  "error": {
    "type": "invalid_request_error",
    "message": "tags: every key must name a tag key defined in claude.ai's settings",
    "details": {
      "error_code": "unknown_tag_key"
    }
  },
  "request_id": "req_018EeWyXxfu5pfWkrYcMdjWG"
}
```

Most other errors, including `404` errors, come without a `details` object.